# Design note: Claude Code approvals on a Claude apps gateway deployment

When users sign in through a Claude apps gateway, Claude Code asks in a security approval dialog before interactive sessions apply sensitive delivered settings.

**Scope of an approval.** Each gateway gets one saved approval. Users are asked again when settings requiring approval change, when they switch gateways, or when they accept a new certificate for the same gateway. Nothing is saved for a loopback development gateway on plain HTTP, which therefore prompts at every sign-in.

**Sandbox keys to plan around.** Approval is needed for keys that weaken isolation or let the sandbox proxy read, reroute, or authenticate traffic: `sandbox.credentials`, `sandbox.filesystem.disabled`, `sandbox.allowAppleEvents`, `sandbox.allowNewRepositories`, `sandbox.allowNestedUserNamespaces`, `sandbox.enableWeakerNestedSandbox`, `sandbox.enableWeakerNetworkIsolation`, `sandbox.network.tlsTerminate`, `sandbox.network.httpProxyPort`, `sandbox.network.socksProxyPort`, `sandbox.network.allowUnixSockets`, `sandbox.network.allowAllUnixSockets`, and `sandbox.network.allowMachLookup`. A `sandbox.credentials` block holding only `deny` rules or `"preset": "standard"` is exempt, because it gives the proxy no credential.

**Install and update.** Since v2.1.246, `claude install` and `claude update` ordinarily defer the dialog to the next interactive session and use the last-approved settings. Gateway deployments wait for the settings fetch at startup, as do clients with `forceRemoteSettingsRefresh` set, so the dialog shows during the command. An install run from a pipe fails there with `Raw mode is not supported`.

**Non-interactive runs.** `claude -p`, Agent SDK sessions, the VS Code extension's chat panel, and the desktop app's Code tab can't display the dialog. Gateway-sent settings usually apply for that run anyway. Settings sent by an organization usually apply when the machine's `forceLoginOrgUUID` is unset or includes it; on v2.1.337 or later, if that key is unset, `allowedAdminConsoleOrgUUIDs` must be unset or include it. No approval is recorded, and caching usually doesn't happen, so the following run must refetch.